Hannah leads a research tooling team whose agent has produced dozens of conversations, each known only by an ID like `5b3f2c1a-8d4e-4f6b-9a7c-2e1d0f9b8a6c`. The team keeps a spreadsheet mapping those IDs to project names.

The Claude Agent SDK can replace the spreadsheet, because it has functions for looking up and changing individual sessions, the stored conversation histories of agent runs. In Python they are `get_session_info()`, `rename_session()` and `tag_session()`. The TypeScript equivalents are `getSessionInfo()`, `renameSession()` and `tagSession()`.

Hannah's team looks up a session with the info function, gives it a human-readable title with the rename function, and uses the tag function to organize sessions by tag, for example one tag per project. Both SDK languages offer the same three capabilities under their own naming style.